The 2026 State of AI Agents Report, a guide on claude.com, offers three examples of high-leverage complex use cases for AI agents, meaning work that requires coordination across systems, functions and decision points. The first is customer intelligence that informs sales strategy. The second is contract lifecycle management that connects legal through procurement. The third is strategic planning agents that synthesize inputs from finance, operations and product teams.